**macOS and Windows SSH hosts with the Claude Desktop on 3P offline installer**

The offline installer for Claude Desktop on third-party (3P) includes neither the remote server nor the Claude Code engine for macOS and Windows hosts. Those are the two programs that Claude Desktop puts on the host of an SSH remote session. If `downloads.claude.ai` is blocked, a session to a macOS or Windows host fails, and the message says that the installer doesn't include the programs. On such a network, connect to Linux hosts only.